**Redrawing a theory of change in Claude after a program change**

Claude can redraw a theory-of-change chain, the boxes and arrows linking a program's inputs to its impact, when the user describes a change to the program in chat. The new component is slotted into the chain. Claude also surfaces the assumptions that the change introduces and shows them alongside the ones that were already there. Adding a family engagement component next to mentoring in a youth mentoring program is one example of such a change.